**Transcripts under Claude Tag channel removal**

Transcripts of a channel's Claude Tag sessions are deleted together with the sessions when the Slack channel is removed, and sessions still running are included. Some sessions that were restarted or expired, and their transcripts, can remain. Since removal can't be undone, export any transcript that must be kept before sending the delete request. Transcripts name the channel by its agent ID. Removal is offered through the Claude Tag API, a beta restricted to Claude Enterprise organizations.